Telling the builder of an eval for a Claude application that "some labels may be stale" gives them nowhere to start. Compare "Case 14's expected answer looks stale - the library changed its default in v3", which identifies the exact case and the cause. The difference lies in cited evidence, which can be a case ID, a file, a function or a line in a transcript. Being specific and pointing to such evidence is what makes an eval audit finding actionable.